**Citations point only to provided documents**

The Claude API's citations feature comes with a guarantee about what a citation can refer to: it will not return citations that point to documents or locations that were not provided as valid sources. If an application sends a set of help center articles, the citations in the response refer to places inside those articles. This is one of the feature's advantages over prompt-based citation techniques, where the prompt asks Claude to produce the references itself. All current Claude models support the feature.